`workflows.max_live_threads` (`CMA_WORKFLOWS__MAX_LIVE_THREADS`, default `128`) is the session-wide cap on dynamic workflow agents for a self-hosted Claude Managed Agents server: all of one session's runs together can have that many agents at once. These agents are not counted toward `limits.max_live_subagent_threads`, the session's limit on subagent threads. Its per-run counterpart, `workflows.max_live_threads_per_run` (`CMA_WORKFLOWS__MAX_LIVE_THREADS_PER_RUN`, default `64`), caps a single run, and the run's other agents wait. Each setting accepts `1` through `2000` with `store.backend: postgres`, or `1` through `128` with `memory`.